# Troubleshooting: `/reload-plugins` did not apply my changes in Claude Code

The Claude Code command `/reload-plugins` brings plugin changes into a running session. These are three cases where it runs into a limit, with the fix for each.

**The reply begins `This reload changes MCP tools`.** The full line looks like this:

```text
This reload changes MCP tools (<server>) — your next message will re-read the whole conversation instead of using the cache. Run /reload-plugins --force to apply.
```

Claude Code held the reload back. It does so when the reload would add or remove a plugin MCP server or the `LSP` tool and that change would invalidate the prompt cache, the cache that saves your next message from re-reading the whole conversation. To accept that cost, run `/reload-plugins --force`, which applies the reload even when the cache is invalidated. Typing `force` with no dashes has the same effect.

**A dependency was installed but isn't in effect.** If a reloaded plugin lacks a dependency that Claude Code can resolve, Claude Code installs it. A reload that went through reports this with `(+ N dependencies: <names>) resolved`. When the reload was held back, or the summary says `installed but not applied`, the fix is again `/reload-plugins --force`.

**The reply says the command isn't available remotely.**

```text
/reload-plugins isn't available over a remote connection in this session.
```

This appears in sessions without an interactive terminal, and nothing was reloaded. There the command is accepted only when you type it into the session yourself, for example in the `-p` prompt or the desktop app's prompt box. A command delivered through Remote Control or relayed from Slack is refused, so enter it directly in the session.